Anthropic's review of a newly submitted Linked billing app, part of the Claude Platform OAuth beta, ends in one of two ways. A rejection leaves you unable to republish on your own, and the Claude Console labels it **Not approved**. With an approval, the app goes live: the **Test users** list disappears from view, test users remain connected, and **Who can link** shows **Any Claude user**. On the OAuth apps page, an app in that live state is marked **Active**.